**Stateless means nothing special to clear, I'd think. Claude's threshold compaction round-trips its results statelessly, so can I treat it as HIPAA eligible?**

No. The HIPAA status of threshold compaction is "Not eligible," and that status covers `/v1/messages` requests that use `context_management` for this feature. Any workload that requires HIPAA eligibility cannot rely on it.

The statelessness you noticed belongs to a separate item. Threshold compaction, the beta feature in which the Claude Messages API summarizes older context automatically at a token threshold, returns its server-side results through the API response and round-trips them statelessly. That detail accompanies the zero data retention status, which is "Eligible" with restrictions on Covered Models. It does not alter the HIPAA status.